Types for Claude Managed Agents (beta) in the C# SDK are grouped by the resource they belong to, one namespace per resource. A file that creates both an environment and an agent therefore imports two namespaces, and a file that starts sessions imports a third. The namespace mirrors the client property that the methods are on:

- `client.Beta.Agents`: `Anthropic.Models.Beta.Agents`
- `client.Beta.Environments`: `Anthropic.Models.Beta.Environments`
- `client.Beta.Sessions`: `Anthropic.Models.Beta.Sessions`
- `client.Beta.Vaults`: `Anthropic.Models.Beta.Vaults`

Check the SDK repository for exact type names rather than inferring them.